**One session needs different instructions from the rest**

Suppose a Ruby service runs many Claude Managed Agents sessions from one stored agent, and a single job calls for another system prompt. The change should affect that job and leave the other sessions alone. Managed Agents supports this at session creation: the session can swap the agent's `system_`, `model` or `tools` for that session only. To do it, the code supplies the `agent` parameter of `client.beta.sessions.create` in its `agent_with_overrides` form, in place of the plain ID or the `type: "agent"` hash.